Every number in a household's tax look-back should trace to a return or part of a report that the advisor knows, as in "the 2024 federal return shows." Claude is not to recalculate, estimate or supply a missing tax constant on its own, and a future-year constant returned as projected instead of published must carry that label each time it is shown. Anthropic's Claude for Financial Advisors plugin sums this up in its `estate-and-tax-brief` skill as "Cite, never compute."